**Should I schedule a job that rotates OAuth tokens for my running agent sessions?**

*On past projects I always wrote a cron task to renew tokens and push them to workers. I was about to build the same thing for Claude Managed Agents.*

You can skip that job for vaulted credentials. A vault is the Managed Agents credential store, and your part is to reference it when you create the session:

```json
{ "vault_ids": ["vlt_..."] }
```

That reference gives the session access to the credentials in the vault. From there, Anthropic substitutes the secrets at runtime and refreshes OAuth tokens automatically before they expire. The refresh depends on the `mcp_oauth` credential having a `refresh` block. A credential stored without one works only until its access token expires.